An advisor receives a message with two questions: what to do about a fund that couldn't be matched, and whether his client's holdings may be saved. He answers the first and ignores the second. What will the document contain?

The `/pre-meeting` skill of Anthropic's Claude for Financial Advisors plugin treats a reply that passes over the save exactly like a no. Without agreement, nothing is saved to the portfolio analytics platform and the analytics don't run. Asking again would be a second request, so Claude is told not to repeat it in that conversation, either here or in `/portfolio-rebalance-review`. The prep document is written as if the platform weren't connected: no "pending", no gap line, no figure computed in place of the analytics, and no further reads on the menu.